**How Claude Code runs builds, tests, and `git` commands**

When Claude compiles a project, runs a test suite, or issues a `git` command in Claude Code, it is not typing into one long-lived shell. Each command is separate from the others at the shell-process level, so only some state survives between them: the working directory can carry over, and so can the aliases, functions, and shell options from your shell startup file. The tool doing this work is named `Bash`, the exact string you use for it in permission rules, subagent tool lists, and hook matchers.